**POSIX is required, case sensitivity is recommended**

POSIX and case sensitivity are the two filesystem properties that matter on a self-hosted Claude Managed Agents host that mounts memory stores (beta), and they carry different weight. POSIX is mandatory: the worker opens memory files with `O_NOFOLLOW`, so Windows hosts are unsupported. Case sensitivity is Anthropic's recommendation, made so that memory paths differing only in letter case stay separate. On macOS, volumes are case-insensitive by default, and such paths collide there.